**Decision guide: should this workload run on Claude Fable 5.2?**

Claude Fable 5.2 (`claude-fable-5-2`) is the current model in Anthropic's Fable line and the most capable one open to every customer. It targets demanding reasoning and long-horizon agentic work. It is still not the usual starting point. Begin most workloads on Claude Opus 5.6, raise the effort level, and run your evals. Move to Claude Fable 5.2 only when those higher-effort results still fall short.

Once the evals justify the move, check four things.

1. **Budget.** Claude Fable 5.2 costs $8 per million input tokens (MTok) and $40 per MTok of output, less than its predecessor Claude Fable 5.1. Cache reads on Claude Fable 5.2 are $0.20/MTok (0.025x the input price), 5-minute cache writes are $10, 1-hour cache writes are $16, and batch pricing is $4 input / $20 output.
2. **Data retention.** Claude Fable 5.2 is a Covered Model, which means 30-day retention is required. An organization configured for zero data retention (ZDR) receives `400 invalid_request_error`.
3. **Capacity.** Priority Tier is not offered for Claude Fable 5.2. The model has a rate limit of its own, apart from the pool that Claude Fable 5.1 and Claude Fable 5 share.
4. **Structured outputs.** These are unavailable on Claude Fable 5.2 in a CMEK organization.

One further branch applies to organizations verified through Anthropic's verification programs, such as the Cyber Verification Program. They can call Claude Mythos 5.2 (`claude-mythos-5-2`), which is the same model as Claude Fable 5.2 with identical capabilities, limits, per-token pricing and API behavior. Everyone else uses `claude-fable-5-2`.